# Questions and answers: identifiers and error strings in the Claude Tag API

**What is a value such as `T0123ABCD` in the beta Claude Tag API?**
It is Slack's identifier for a workspace. It appears as `workspace_id`, a string starting with `T`, in `BetaClaudeTagSlackWorkspaceIdentifiers`:

```json
{ "workspace_id": "T0123ABCD" }
```

**Is that an identifier of the API?**
No. It is the identifier that Slack shows, and it is Slack's own. The same is true of the values in `BetaClaudeTagSlackChannelIdentifiers`, which holds the identifiers Slack shows for a channel.

**What starts with `apr_`?**
A Bundle Domain's identifier does. It is given in the `domain_id` field of `BetaDomainAlreadyExistsErrorDetails`, next to the `error_code` value `domain_already_exists`.

**Are there other domain error codes?**
There are two: `domain_limit_exceeded`, in `BetaDomainLimitExceededErrorDetails`, and `domain_read_only`, in `BetaDomainReadOnlyErrorDetails`. Neither object has a `domain_id` field.

**Which error codes name bundles?**
`BetaBundleAttachmentNotSupportedErrorDetails` carries `bundle_attachment_not_supported`, `BetaBundleLimitExceededErrorDetails` carries `bundle_limit_exceeded`, and `BetaBundleOnCallErrorDetails` carries `bundle_on_call`.

**Is there a limit error for plugins?**
Yes. `BetaPluginLimitExceededErrorDetails` carries the code `plugin_limit_exceeded`. Like the three bundle objects, it has `error_code` as its only field.